**Q: I assumed the per-search fee covers the search results themselves. So follow-up messages in the same chat shouldn't be paying for them, correct?**

That assumption is wrong on both counts. With the Claude API web search tool, the $10 USD per 1,000 searches fee pays for running searches, while the results are billed separately as input tokens.

Those tokens count in two places. Within one turn, if Claude runs a search and then keeps searching, the results count as input. They also count as input tokens in later turns of the conversation. A user who asks three follow-up questions after a research answer is therefore sending requests whose input includes those search results, so estimate multi-turn costs with that in mind.